A publishing house is licensing a tool that writes summaries of manuscripts, and its editorial director asks whose property those summaries will be. Where a SaaS product generates AI output such as drafting, summarization or analysis, the saas-msa-review skill in Anthropic's claude-for-legal commercial-legal plugin asks who owns the outputs and whether the vendor can use them as training examples. It also has Claude check the subprocessor list and data flow, because the vendor may send customer data to a third-party LLM (OpenAI, Anthropic, Google), and that is where it shows up.

The next step is the downstream regulatory chain: whether the vendor's use of the customer's data for AI creates regulatory exposure for the customer. The skill cites EU AI Act deployer obligations, FTC §5 undisclosed data-sharing exposure (*FTC v. Humor Rainbow/OkCupid*), and state AI laws.